Before calling the Zoom REST API, a server needs an access token. The Zoom plugin's meeting dashboard example, in `anthropics/knowledge-work-plugins`, obtains one from three environment variables. `ZOOM_ACCOUNT_ID` goes into the URL `https://zoom.us/oauth/token?grant_type=account_credentials&account_id=...`. The other two form the string `ZOOM_CLIENT_ID:ZOOM_CLIENT_SECRET`, whose base64 encoding, held in `credentials`, follows the word `Basic` in the `Authorization` header. The POST body is `null`, and the token is read from the response's `access_token` field. This logic lives in the function `getAccessToken()`.

```javascript
const response = await axios.post(
  `https://zoom.us/oauth/token?grant_type=account_credentials&account_id=${process.env.ZOOM_ACCOUNT_ID}`,
  null,
  { headers: { 'Authorization': `Basic ${credentials}` } }
);

return response.data.access_token;
```